# How to set a group spend limit on Claude Enterprise

A group spend limit on a Claude Enterprise plan is a monthly cap that applies per user to the members of a group. It is relevant only to organizations on usage-based billing.

**Steps**

1. Go to Organization settings > Usage.
2. Under Spend limits, select the "By group/tier" tab.
3. Click "+."
4. Select a group, then add a custom limit.
5. Click "Add spend limit" to finish.

The amount is per user, so it is each member's monthly limit.

**Which limit applies**

A member can be covered by several limits at once, and three rules decide between them:

- An individual limit always overrides a group limit. This holds whether the individual amount is higher or lower than the group amount.
- For a member of multiple groups with different limits, the Multi-group spend limit setting under Spending defaults controls whether the higher or the lower limit applies. Check this setting when your groups overlap.
- The org-wide limit remains the hard ceiling, whatever the group and individual limits are.

**After setup**

You don't need to reapply a group's limit as people come and go. Membership changes take effect automatically: a user inherits the limit as soon as they join the group and loses it as soon as they leave. If someone in the group appears to be held to a different amount, look for an individual limit first, then for membership in a second group with its own limit.